**`not offered here` and `not offered for this model`**

Both phrases can appear in the value of the **Auto mode server** row in Claude Code's `/status`, which reports on auto mode's server-side checks, and they call for different actions. `not offered here` says the checks aren't available to this session, and the next step is to contact support. `not offered for this model` says the session is running on an older Amazon Bedrock model. In that case, switch to a model or inference profile that auto mode supports.